**No error, status fine, yet no thinking in the response. Extended thinking is enabled, and my request ends with an assistant message that begins with plain text. Bug?**

That's expected behavior on the Claude API. With extended thinking (thinking type `"enabled"` and `budget_tokens`), the final assistant turn in your request has to start with a thinking block. When it starts with anything else, the API serves the request with thinking off. On models that support extended thinking, such as Claude Haiku 4.5, Claude thinks at the start of each assistant turn that you leave unprefilled. Supplying the opening of the reply yourself is a prefill, and on models that accept prefill it is served without thinking. Drop the prefilled text to get thinking back.